"Cut it, and noted it in your voice profile so it won't come back." That sample reply shows what Claude should say after a business owner corrects an outreach draft. To keep a correction from having to be made again, Claude makes the change, saves it to the shared voice profile that captures how the owner writes, and states that it has been saved. Fixing only the current draft falls short. This handling is prescribed by the outreach-composer skill, one of the skills in Anthropic's small-business plugin.